**Comparison: two K–2 arcs that include a read-aloud**

For K–2 English language arts, the `k12-lesson-plan-creation` skill (part of Claude for Teachers) sorts lessons by target standard. RF (Foundational Skills) standards call for Lesson Type A, Phonics/Decoding. RL/RI (Reading Literature/Informational) standards call for Lesson Type B, Comprehension via Read-Aloud. The two types both have a brief phonics review warm-up and differ in primary focus. The table sets Type A's full literacy block beside Type B's typical arc.

| Stage | Full literacy block | Comprehension via Read-Aloud |
|---|---|---|
| When used | Only when the teacher asks for the whole block, 60–80 minutes | RL/RI standards |
| Opening | Phonological Awareness (oral only, no print); Phonics (explicit phoneme-grapheme mapping, real and nonsense words); Decodable Practice | Phonics Warm-Up, 5 minutes |
| Read-Aloud | Complex, content-rich text, nonfiction at least half the time | Anchor text, with planned stops for oral text-dependent questions |
| Talk and words | Vocabulary & Discussion, 2 Tier 2 words | Text-Dependent Discussion, then Vocabulary, 2 Tier 2 words |
| Shared Writing | 1–2 co-constructed sentences | Co-constructed response using the target words |
| Exit Ticket | One word-reading and one word-spelling item | One oral or simple written comprehension question |

The Type B discussion is an oral think-pair-share in which every student responds. Its questions move from general understanding to key details, vocabulary and simple inference.

Three K–2 non-negotiables hold in either arc. Three-cueing, meaning guessing a word from a picture, context or its first letter, is excluded. Phonics practice uses decodable text, not leveled or predictable text. The read-aloud is instructional, with a complex, content-rich text chosen deliberately.